**Q: The `anthropic-beta` header is marked optional, so I can drop it when creating a Claude Tag Bundle, right?**

Keep it. The header's type reads as an optional array, but the Create Bundle endpoint of the Claude Tag API (`POST /v1/organizations/claude_tag/bundles`) is in beta, and requests to it must send the value `experimental-claude-tag-2026-10-21` in that header. In curl the line is:

```bash
-H 'anthropic-beta: experimental-claude-tag-2026-10-21'
```

This is a different header from `anthropic-version`, so setting a version such as `2026-10-21` does not stand in for it. Add the beta value to each call that creates a Bundle, the named set of access Claude can use in a Slack channel or workspace.